A second `cache_control` breakpoint protects a fast-growing Claude conversation from prompt cache misses. The lookback, which searches backward through 20 positions per breakpoint, can find only entries that earlier requests already wrote. If the conversation may push its breakpoint 20 or more blocks past the last write, add the second breakpoint closer to that position from the start, so that a write accumulates there before it is needed.